One parcel locker company's ticket mentioned both a missing package and a refund, and Claude filed it under `Order Tracking`. The developer would like to see how Claude got there.

The Claude API can return a summary of how Claude reached a classification. The request sets `thinking` to `{"type": "adaptive", "display": "summarized"}`, and the code reads the response's `thinking` blocks. In the Python SDK with Claude Haiku 5.5:

```python
import anthropic

client = anthropic.Anthropic()

message = client.messages.create(
    model="claude-haiku-5-5",
    max_tokens=2048,
    thinking={"type": "adaptive", "display": "summarized"},
    messages=[{"role": "user", "content": classification_prompt}],
)
thinking_blocks = [b for b in message.content if b.type == "thinking"]
```

The variable `classification_prompt` holds the ticket text and the instructions. Claude can skip thinking on a simple ticket, so some responses have no `thinking` block, and the code must handle an empty `thinking_blocks` list.